**On-brand materials without a designer**

Presentation decks, social graphics and one-pagers can be produced with Claude at one media agency and still stay on-brand with no designer in the loop, Anthropic's case study reports. The case study names two skills as examples of heavy investment at that agency. One is an SEO audit skill, and the other, which generates these materials, is the brand skill that Brainlabs built.